Suppose someone who already has an account with your product clicks **Continue with Claude** while adding your connector, and their Claude email address is the one on that account. If they have to log in to the existing account before going further, don't discard Claude's saved authorization request. Prompt for a new login and look at which account they enter. When it's the account with the matching address, link it, then show the permission screen on which they grant Claude access. When it's a different account, leave it unlinked. This is the email-match outcome in Claude Platform's beta connector sign-up flow.